The design-playground template of the playground skill (Playground plugin, anthropics/claude-plugins-official) suggests several page- and system-level topics for interactive HTML playgrounds. A layout builder covers sidebar width, content max-width, header height and grid. A typography scale covers base size, ratio and line heights across h1-body-caption. A color palette generator starts from a primary hue and derives secondary, accent and surface colors. A dashboard density playground has an airy-to-compact slider that scales everything proportionally.